Helping a user understand a topic during the discussion is the purpose Anthropic gave for the charts, diagrams and visualizations that Claude draws in-line, a beta feature announced on March 12, 2026. Polished work meant to last and to be shared or downloaded is handled by a different feature that Claude's conversations already had: the permanent tools and documents called artifacts.